**Q: I came across a Code with Claude session title that mentions NTT, Mizuho and Mercari together. That seems like an odd mix of companies. What kind of session was it?**

"Building AI-native across industries with NTT, Mizuho and Mercari" was a conversation on the Founder stage at Code with Claude, and the mix of industries was its subject. Leaders from the three companies compared what building AI native looks like in three different fields: telecommunications, banking and consumer commerce. The format was a conversation among the leaders from NTT, Mizuho and Mercari, and it was listed separately from the event's Workshop and Builder stage sessions.